**Q: To allow WSL sessions in Claude Desktop on Windows, I assume I add `disableWslSessions` next to our other Claude Code registry policy, delete managed-settings.json, and have everyone restart the app?**

All three steps need correcting. The value belongs under the Claude Desktop policy key, `HKLM\SOFTWARE\Policies\Claude`, which is separate from the `ClaudeCode` key that carries Claude Code managed settings. Set it there to the `REG_SZ` string `false` or the `REG_DWORD` `0`, on Claude Desktop v1.19367.0 or later.

Keep `C:\Program Files\ClaudeCode\managed-settings.json` where it is. Once `disableWslSessions` is `false` under HKLM, Desktop allows WSL sessions even with that file present.

A restart isn't needed either, because Desktop reads the policy every time a WSL session starts.